Whether a staff member already knows what the result should look like decided which model to pick at one Texas nonprofit. Someone with a clear picture of the output who wanted Claude as the workhorse was pointed to Claude Sonnet 5.5, and someone who didn't know the answer to their own question was pointed to Claude Opus 5.5. This was the guidance of Jay Martin, who manages marketing and communications at Montgomery County Food Bank, according to a Claude customer case study.